A `session_thread` object is what List Session Threads returns for each thread in the Claude API's beta Managed Agents API on Amazon Bedrock. In the sample 200 response, its `id` starts with `sthr_` and its `session_id` with `sesn_`. It also carries three nested objects, `agent`, `stats` and `usage`, alongside these fields:

```json
{
  "id": "sthr_011CZkZVWa6oJjw1rgXZpnBt",
  "archived_at": null,
  "created_at": "2026-03-15T10:00:00Z",
  "parent_thread_id": null,
  "session_id": "sesn_011CZkZAtmR3yMPDzynEDxu7",
  "status": "idle",
  "type": "session_thread",
  "updated_at": "2026-03-15T10:00:00Z"
}
```